Kenji checked the process cap on his Claude Code runner, saw the word `max`, and concluded nothing was restricting it. Builds still hit `Resource temporarily unavailable` under load.

He read only one level. For a runner in a Claude Code self-hosted environment, in public beta on Team and Enterprise plans, `pids.max` is the file holding a cgroup's process and thread limit, and the directories above the runner's can hold limits too. To see which limit applies, he should read `pids.max` in the runner's cgroup directory and then in every directory above it.

The lowest value among them is the limit in force. A value of `max` says only that this particular level sets no limit. If his runner's directory shows `max` but a parent shows 1000, then 1000 is what his sessions run under.